Ana duplicated a client's website repository to start a spin-off. In the copy, `claude --worktree redesign` fails with `is a leftover worktree`, and she is tempted to delete the `redesign` directory and run the command again.

For this Claude Code error and its twin, `belongs to a different repository`, the fix is to choose another name for the worktree, the separate git working directory the session runs in:

```bash
claude --worktree redesign-2
```

Deleting the directory and reusing the name is open to her only under two conditions: the directory holds no work worth keeping, and the project was neither copied nor moved. Ana's project was copied, so she should not take that route. After a copy or a move, a retry with the same name can fail with an `is already checked out` error.